**Q: New to this. What can Claude look up in Leadfeeder once it's connected, and what are those tools called?**

The Leadfeeder connector for Claude includes a group of retrieval tools whose names begin with `get_`. For the account there is `get_account_info`. Buyer personas have two tools, `get_buyer_persona` and `get_buyer_personas`. Campaigns have three: `get_campaign`, `get_campaigns` and `get_campaign_stats`. For companies, the connector offers `get_company` and `get_companies_by_ids`. Leadfeeder is the service that identifies companies visiting your website and how well they fit your ideal customer, and its Claude marketplace listing says you work with it by asking Claude in plain language.